**`subagents` and `workflows` compared**

Two attributes under `multiagent.multiagent_20261001` in the `anthropic_beta_agent` resource look alike but cover different activities. The resource belongs to the Anthropic Terraform provider (public beta) and describes a Claude Managed Agents agent. `subagents` sets whether the agent can spawn session threads, and `workflows` sets whether it can start workflow runs.

| | `subagents` | `workflows` |
|---|---|---|
| Optional nested attributes | `disabled`, `enabled` | `disabled`, `enabled` |
| Fields in `disabled` | None | None |
| Optional attributes in `enabled` | `inline_agents`, `predefined_agents` | `inline_agents`, `predefined_agents` |
| What `inline_agents` controls | Whether the agent can define inline agents when it spawns session threads | Whether a run's plan can define inline agents |
| Default of `inline_agents` | Enabled | Enabled |
| Effect of removing `inline_agents` | The current value is kept | The current value is kept |

The structure matches on both sides, and the difference lies in who does the defining. Under `subagents.enabled`, the agent itself defines inline agents as it spawns threads. Under `workflows.enabled`, the plan of a workflow run defines them.

The matching name `predefined_agents` does not indicate a shared list. `subagents.enabled.predefined_agents` and `workflows.enabled.predefined_agents` are separate, and placing an agent in one does not add it to the other. An agent meant to be a predefined choice both for session threads and for a run's plan needs an entry in each list.

Each side has its own `disabled` block. This value turns subagents off and workflows on:

```terraform
multiagent = {
  multiagent_20261001 = {
    subagents = { disabled = {} }
    workflows = { enabled = {} }
  }
}
```